Which paths can an agent touch with `read`, `write`, `edit`, `glob` or `grep` in a self-hosted sandbox for Claude Managed Agents? Only the working directory and any extra directories you permit, and of those, some can be closed to `write` and `edit`. Commands issued through `bash` fall outside this rule entirely. The SDK's `AgentToolContext` applies it through two options: `allowed_roots` (`allowedRoots` / `AllowedRoots`) extends reach, and `read_only_roots` (`readOnlyRoots` / `ReadOnlyRoots`) blocks modification.